A data scientist browsing openings at a global investment manager notices a team name she does not recognize and wants to know which group there decides whether an AI tool is worth spreading company-wide.

At T. Rowe Price, that group is T. Rowe Price Labs, the firm's enterprise AI and data innovation hub. Under the AI leadership model that T. Rowe Price announced in August, before its September 10, 2026 announcement with Anthropic on expanding Claude, T. Rowe Price Labs is charged with evaluating AI and scaling it across the firm. The same model places AI leaders inside Investments and Global Distribution. The firm's work with Claude, Claude Cowork and Claude Code runs under this model, though each individual application is owned by the business.